GetAgent, ListAgents and ListAgentVersions are the read endpoints for agents, the saved configurations in the Claude Managed Agents beta. All three use `GET`.

```
GET /v1/agents                        ListAgents
GET /v1/agents/{agent_id}             GetAgent
GET /v1/agents/{agent_id}/versions    ListAgentVersions
```

ListAgents lists the agents. GetAgent returns the details of the one agent named by `agent_id`. ListAgentVersions lists the versions of that agent. Like other Managed Agents agent endpoints, they require the `anthropic-beta: managed-agents-2026-04-01` header in addition to `anthropic-version` and an API key.